**Q: Spreadsheet mechanics in Anthropic's comps-analysis skill: what does it say about references, percentages and outliers?**

Three build-time rules cover this in the comps-analysis skill, which Anthropic's financial-services repository provides for comparable company spreadsheets. For headers, Claude is told to use absolute references, which stay fixed on one cell; the skill's example is `$C$6`, which it says locks the header row. For number formats, percentages are to appear as percentages and not as decimals. For outliers, Claude adds conditional formatting, formatting triggered by a cell's value, so that unusual figures are highlighted automatically. The skill's practical tips suggest a threshold for that color-coding: values more than 2 standard deviations out.